A prompt cache miss on all the messages of a Claude API conversation, sometimes joined by a miss on the tool definitions and system prompt, can follow an adjustment to the thinking configuration. The messages always miss after such an adjustment, whereas the outcome for tools and the system prompt varies with the model. The two settings that produce this pattern when changed between requests are `thinking.type` and `budget_tokens`.